Someone trying de novo miniprotein binder design for the first time can work entirely from public data. The structures are fetched by the user from the Protein Data Bank (CC0 1.0 public-domain dedication) and the sequences from UniProt (Creative Commons Attribution 4.0), so nothing from either database is redistributed. Customer, sponsor and unpublished material is absent altogether. The target in this setup is the human PD-L1 IgV domain, and the package that defines it is the Binder Gauntlet sample, found at `binder-gauntlet/sample` in the anthropics/life-sciences repository on GitHub.